Commit Commands, a Claude marketplace plugin for git, has three requirements. Git must be installed and configured, and the repository needs a remote origin configured. For creating pull requests there is a further condition: the GitHub CLI (`gh`) must be authenticated.